# Custom Connectors and Remote MCP in the Claude Apps

The Model Context Protocol (MCP) is an open standard that Anthropic created so that AI applications can connect to tools and data. In the past, an MCP server could only run locally, for example on a user's laptop. Developers can now build and host remote MCP servers, which talk to AI apps over the internet and give models access to tools and data hosted there.

Custom connectors are how a person links Claude to a remote MCP server of their choosing. There are two routes. One is to connect to a remote MCP server that already exists. The other is to build your own remote MCP server, which can be made to work with any tool. Either way, Claude gains a direct connection to the software and data sources that the person works with.

Custom connectors using remote MCP work in Claude, Cowork, and Claude Desktop. They are offered on the Free, Pro, Max, Ultra, Team, and Enterprise plans, and a Free user may have only one.

Two limits matter before connecting anything:

1. **Verification.** The service behind a custom connector may not have been verified by Anthropic. After the connection is made, Claude can access that service and take action in it.
2. **File transfers.** File transfers are a beta feature that sends files to connected apps and saves files from them. Claude can't use this feature through a custom connector, so a workflow that depends on it won't get it from a custom connector.